**Diagnosing silence: a Managed Agents session that shows nothing new**

A monitoring screen for Claude Managed Agents goes quiet, and the expected events never appear. Two unrelated causes produce this picture, so rule them out in turn.

**First suspect: the connection.** Check your logs for a read timeout or a reconnect. The session's Server-Sent Events (SSE) stream, `GET /v1/sessions/{id}/events/stream`, does not resend anything. Events emitted while you were disconnected are missing from the replacement stream. To test this, list the history with `GET /v1/sessions/{id}/events`. If the events are there, the session was working and your client missed them. The lasting fix is called consolidation: at each connect or reconnect, open the stream first, fetch the history second, then process history followed by stream while skipping any `event.id` already handled.

**Second suspect: a self-hosted worker.** This applies only to sessions on a self-hosted environment, where your workers claim work items. If a worker claims an item and fails it, for instance on a memory-store mount error, the session sits `idle` with `stop_reason: requires_action`, and no error event is emitted. That stop reason ordinarily means a call is waiting on your client, so look in the history for an unanswered call as well. When the worker did fail, send a `user.interrupt` event. It puts the work back in the queue for the next worker claim.

**Do not generalize the second remedy.** An interrupt sent to a session that is already `idle` is normally a no-op, and the failed work item on a self-hosted environment is the exception. If the silence came from a dropped connection, an interrupt recovers no events, and it would halt an agent that is still running.